**Get Deployment on Claude Platform on AWS**

Get Deployment retrieves one Managed Agents deployment (beta), a configured instance of an agent. On Claude Platform on AWS the request goes to a regional `aws-external-anthropic` host and is signed with SigV4 using AWS credentials. The example also sends a session token and the workspace ID as headers:

```bash
curl https://aws-external-anthropic.$AWS_REGION.api.aws/v1/deployments/$DEPLOYMENT_ID \
    -H 'anthropic-version: 2026-10-21' \
    -H 'anthropic-beta: managed-agents-2026-04-01' \
    --aws-sigv4 "aws:amz:$AWS_REGION:aws-external-anthropic" \
    --user "$AWS_ACCESS_KEY_ID:$AWS_SECRET_ACCESS_KEY" \
    -H "x-amz-security-token: $AWS_SESSION_TOKEN" \
    -H "anthropic-workspace-id: $ANTHROPIC_AWS_WORKSPACE_ID"
```